A dashboard of today's Claude tokens and dollars has to combine two endpoints. The dollar panel can only be fed by `/v1/organizations/analytics/cost` (Usage and Cost Analytics API, beta), up to the `data_refreshed_at` that marks the end of complete data, since the legacy `cost_report` is daily and ends at the last UTC midnight. The token panel uses the legacy `GET /v1/organizations/usage_report/messages` with `bucket_width` of `1h` or `1m`, because `1d` ends at that midnight too. Expect roughly 30 minutes of lag and no sight of the bucket in progress.